**Pricing a nightly job on Claude Sonnet 5**

An online bookstore tags new catalog entries by genre every night. The job uses about 10 million input tokens and 1 million output tokens, nobody waits for the results, and the developer wants a smaller bill.

Claude Sonnet 5 (`claude-sonnet-5`) costs $2 per million input tokens and $10 per million output tokens. MTok, the unit in Claude pricing tables, means one million tokens. At base prices the nightly run costs $20 for input plus $10 for output, or $30.

Submitting the work through the Batch API cuts that in half, because batch requests receive a 50% discount on both input and output. The effective rates become $1 and $5 per million tokens, and the same run costs $10 plus $5, or $15. Since an output token costs five times as much as an input token on Claude Sonnet 5, short tag lists also help.